Memory, skills and connectors that a person has already configured in Claude carry over when that person starts using Claude Duet, the proactive agent in research preview. The reason is the account: Claude Duet runs on the existing Claude account. Although Claude Duet and the Claude app are two distinct apps, a person who moves between them is working with the same Claude.